**Data terms for `/v1/agents`, `/v1/sessions` and `/v1/environments`**

Calls to these three endpoints work with a product whose sessions hold state: a transcript remains stored until you delete it. As a result, the product falls outside zero data retention (ZDR), unless it is self-hosted under Legacy ZDR. HIPAA eligibility is absent as well, across every sub-feature, session budgets among them. The product behind the endpoints is Claude Managed Agents, currently in beta.